Tomás spent a morning refining a request until Claude produced good variance commentary for cost center 410. He covers six more cost centers and had started pasting the text into a notes file to edit by hand each time.

A Claude skill, which is a written procedure Claude follows for one task, lets him run the same request for any cost center. In the chat where the request worked, he sends a message like this:

```
Save this request as a skill called variance-commentary. It should ask which cost center, month, and export to use, and keep the rest of this request as it is. It should not send or post anything.
```

Claude turns the conversation into a repeatable skill, and Tomás saves it when Claude finishes. If skills are off for him, he keeps his first message and reuses it.